**Postmortem: a preflight check that asked the Models API the wrong question**

*Summary.* A file-conversion service screens each Claude model before sending it requests that include the code execution tool, the feature that lets Claude run Bash commands and edit files in a sandbox. The screen treated `claude-haiku-4-5-20251001` as unsuitable, although the model supports the tool.

*Root cause.* The Models API exposes two fields with similar names:

| Field | Question it answers |
|---|---|
| `capabilities.server_tools.code_execution.supported` | Does this model accept the code execution tool? |
| `capabilities.code_execution` (top level) | Can code running in that tool call the request's other tools, as in programmatic tool calling? |

The screen relied on the second field. For Claude Haiku 4.5 the two questions diverge: the model accepts the tool but has no programmatic tool calling.

*Contributing misunderstanding.* The team assumed that a model without programmatic tool calling would refuse the newer tool types. Claude Haiku 4.5 accepts both `code_execution_20260120` and `code_execution_20260521`. They behave like `code_execution_20250825` there, since programmatic tool calling is absent and REPL state persistence depends on it. The conversions need only Bash and files, so nothing was missing.

*Fix.* The screen now reads `capabilities.server_tools.code_execution.supported`, the correct check for tool support ahead of a request.

*Verification.* Results were compared with the Opus, Sonnet and Haiku models that support the tool, each of which takes all three current versions:

- Haiku: `claude-haiku-5-5`, `claude-haiku-4-5-20251001`
- Sonnet: `claude-sonnet-5-6`, `claude-sonnet-5-5`, `claude-sonnet-5`, `claude-sonnet-4-6`
- Opus: `claude-opus-5-6`, `claude-opus-5-5`, `claude-opus-5`, `claude-opus-4-8`, `claude-opus-4-7`, `claude-opus-4-6`, `claude-opus-4-5-20251101`